**How to connect Claude Tag to an issue tracker**

Claude Tag (@claude) reaches SaaS services through plugins in the GitHub repository anthropics/claude-tag-plugins. Because there is one plugin per service, a workspace installs only what it uses. These steps set up a project tracker.

**Step 1: Add the marketplace.** This has to come before any install:

```bash
claude plugin marketplace add anthropics/claude-tag-plugins
```

**Step 2: Choose the tracker.** Three plugins handle project tracking:

- asana works with tasks, projects, sections and comments, and it can list, search, create and update.
- jira searches with JQL, creates and transitions issues, and covers comments and sprints.
- linear covers issues, projects, cycles and teams.

**Step 3: Install it.** A plugin is named as `<plugin>@claude-tag-plugins`. For Jira:

```bash
claude plugin install jira@claude-tag-plugins
```

Other services are added in the same way, for example:

```bash
claude plugin install datadog@claude-tag-plugins
```

**Step 4: Use the agent.** After installation, the plugin's skills activate automatically when they are relevant.

**About credentials.** The plugins include no instructions for setting up authentication. The runtime is responsible for it and injects credentials into outbound requests. The environment variables that plugins refer to, such as `$ATLASSIAN_API_TOKEN`, `$DD_API_KEY` and `$BQ_TOKEN`, are there only so that requests are well-formed, and they may contain placeholder values.